**`events.list` with only a session ID**

`client.beta.sessions.events.list`, called from the Python SDK with a session ID and no filter, retrieves the full event history of a Claude Managed Agents (beta) session. The events are in the result's `data` attribute, and each one exposes a `type` string and a `processed_at` value:

```python
events = client.beta.sessions.events.list(session.id)
for event in events.data:
    print(f"[{event.type}] {event.processed_at}")
```

In this snippet `client` is the SDK client and `session` is the session being inspected.